A `model_map` entry links one model ID that an agent can name to the ID that your model gateway expects, on a self-hosted Claude Managed Agents server using the `gateway` provider. The server refuses any model that lacks an entry. Quote every value. Under `format: vertex-raw-predict`, a value can't contain a colon. Entries are needed even where the two IDs match:

```yaml
inference:
  gateway:
    model_map:
      claude-opus-5-6: "claude-opus-5-6"
      claude-sonnet-5: "claude-sonnet-5"
```